Inscribe's Claude-powered tools for fraud detection, document verification, and risk analysis have effects for both end users and institutions, according to Anthropic's case study on the company. For end users, the tools mean faster application processing and potentially greater access to financial services. For financial institutions, the reduction in manual review allows them to offer more cost-effective products and improved customer experiences.